Some Claude models write progress updates between tool calls, and a streaming Messages API client may want those notes and no other thinking text. The thinking display setting, which governs the text in `thinking_delta` events, covers this case with `"updates"`, a value in beta. For short labels that describe Claude's current work, no more than one per delta, the setting offers `"titles"`, also in beta.